The trend panel and the week-over-week movers on the Operations Command Center dashboard get their data from step 3 of the `morning-plant-pulse` skill, and the following pulse run reads the same data back. In the claude-for-manufacturing plugin (GitHub repository anthropics/claude-plugins-official), the agreed shape of that handoff is written down in `shared/contracts/pulse-day-record.md`. The contract is part of chain 3 (morning plant pulse), carries contract version 1, and is called the pulse day record.